If a script lists a Claude Managed Agents memory store and finds paths, sizes and hashes but no text, nothing has failed. Listing a memory store, the public-beta collection of text files shared across sessions, returns metadata only by default. That default for `client.beta.memory_stores.memories.list` in the Python SDK is `view="basic"`. A review workflow that needs to read what each memory says can have `content` included in every listed item by passing `view="full"`.